**Tracing the timeline of a self-hosted work item**

The history of a work item in a Claude API self-hosted environment can be read from its RFC 3339 timestamps. Creation is recorded in `created_at`, which is a non-nullable string. The start of execution, the latest heartbeat, a stop request and the end of execution appear in `started_at`, `latest_heartbeat_at`, `stop_requested_at` and `stopped_at`, each of which can be null. User-supplied string key-value pairs, such as `{"foo": "string"}`, are kept in `metadata`. All of these fields sit next to `acknowledged_at` on the beta `BetaSelfHostedWork` object.